`/slack:find-discussions` is one of the slash commands in the Slack plugin for Claude Code, which lives in Anthropic's `knowledge-work-plugins` repository. It takes a topic as its argument and finds discussions about that specific topic across Slack channels.

```
/slack:find-discussions <topic>
```

The argument is the subject being looked for rather than a channel name, and the command looks across channels instead of within one named channel.